**No login fields for AWS or Google Cloud secret stores**

When self-hosted Claude Managed Agents stores credential secrets on AWS or Google Cloud, the server authenticates just as it does for inference, and the example settings blocks have no login method. What you supply is a place and a name prefix. For AWS Secrets Manager the place is a region, and for Google Cloud Secret Manager it is a project ID (the project number is the wrong value). Both go in the `secret_store` block of the settings file:

```yaml
secret_store: {type: aws_secrets_manager, region: us-east-1, prefix: cma-server/prod/}
```

```yaml
secret_store: {type: gcp_secret_manager, project: my-project, prefix: cma-server-prod--}
```